**Before and after: shortening the evidence panel in an app built on Claude search results**

A developer portal shows each answer from `claude-opus-5-6` beside the passage that supports it. The passage comes from `cited_text`, a field of the `search_result_location` citation that the Claude Messages API returns when citations are enabled on `search_result` blocks.

**Before.** Each page was sent as one text block:

```json
"content": [
  {"type": "text", "text": "Send your API key in the Authorization header. Standard accounts get 1000 requests per hour."}
]
```

An answer sentence about API keys cited this block, and the panel displayed the hourly limit along with the header rule. That result is by design. `cited_text` is a string containing all of `content[start_block_index:end_block_index]` joined together, so it brings along whatever shares a block with the fact that was used. The surplus did not raise the output token count, because `cited_text` is excluded from it, but readers had to hunt for the relevant line.

**After.** `claude-opus-5-6`, like the other models that support search results, cites complete text blocks and never a substring of one. The team therefore changed the input and gave each topic its own block:

```json
"content": [
  {"type": "text", "text": "Send your API key in the Authorization header."},
  {"type": "text", "text": "Standard accounts get 1000 requests per hour."}
]
```

A citation covering just the first block now carries `start_block_index` 0 and `end_block_index` 1, and its `cited_text` holds the header rule alone. A citation that spans both blocks, 0 to 2, still returns both sentences concatenated. The text block is the smallest citable unit, so the sizes chosen for the blocks in `content` set how narrow any citation can be.